**Q: Can I call Claude Code from a shell script without the chat interface popping up?**

Yes. That is headless mode, which the Claude Code docs now call non-interactive mode. Add the `-p` flag, short for `--print`, and Claude Code runs as a one-shot command with no interactive UI:

```bash
claude -p "summarize the changes in this diff"
```

It reads standard in and writes standard out, so you can place it in a pipe like any other shell tool.

Headless mode is the right pick when the job needs your own environment or logic wrapped around the run. When the work can run on Anthropic's infrastructure, a cloud scheduled task (a saved prompt that runs on a trigger, in research preview) is the default for repeat work.